Scheduled tasks in Claude that use the cloud browser can use a saved login set to "Always allow." The first time a task needs the login, you approve it for that task on the web, in Claude for Mac, or in Claude for iOS. Later runs usually don't need to ask. Once approved, Claude can sign in and act as you on that site while you're away. To stop this, switch the login to "Ask every time," remove the login, or delete the task. Saved logins are in beta, rolling out gradually on Pro, Max, and Ultra plans in the US.